The Connector options step (Step 12) of the `onboarding` skill in the Claude for Manufacturing plugin is deferrable. If the plant says "Later", the step ends, and each system stays on the gaps list, the skill's record of what is still missing, with the entry "connector options not reviewed". The review can be picked up afterwards: asking "what are our connector options" runs the step again on its own.